WebAssembly-based features perform significantly better when JavaScript can use shared memory, and Zoom powers its advanced features this way. The web API that provides that shared memory is SharedArrayBuffer (SAB). Developers building on the Zoom Meeting SDK for Web can find a reference page about it, titled "SharedArrayBuffer for Zoom Meeting SDK Web", in the partner-built Zoom plugin of Anthropic's knowledge-work-plugins repository on GitHub.